A type design student plans to redraw a few letters of an existing open font for a class project and share the result. He wonders whether he may keep calling it by its original name. His candidates come from the `THIRD_PARTY_NOTICES.md` file of Anthropic's anthropics/skills repository, where the fonts are licensed under the SIL Open Font License v1.1.

That license defines a Reserved Font Name as a name specified as such after the copyright statement, and it allows derivative fonts to be bundled or redistributed with software provided they do not use reserved names. Five fonts in the file carry one: Erica One reserves "Erica One", IBM Plex Mono (copyright 2017 IBM Corp.) reserves "Plex", Italiana reserves "Italiana", Libre Baskerville reserves "Libre Baskerville", and Lora reserves "Lora". If he modifies IBM Plex Mono, the word to avoid in his new name is "Plex".